**Run time of run_eval**

`run_eval`, the Python function that sends every test case in a dataset to Claude in the Claude Academy course "Claude with Amazon Bedrock", does not finish instantly. Even with Claude Haiku, processing a full dataset can take 30 seconds or more. Developers running the evaluation for the first time should expect that wait on the call below. The course leaves optimization techniques for later lessons.

```python
results = run_eval(dataset)
```